# Worked example: linking from the customer's side

Priya works at a company that uses a writing app built on Claude. The app offers linked billing, a beta feature in which the company links its Claude Console organization to the app and Anthropic bills the company directly.

**Starting.** Priya clicks "Link your Claude organization" in the app and signs in to Claude. Her email belongs to two organizations, so she picks one. Had she lacked a Claude account or a Console organization, she could have created them at this point, added credits, and come back to finish.

**Setting a limit.** After reading how billing works, she may set a monthly spend limit for the app or continue without one. An app that is still in testing would require a limit of $50 or less.

**Approving.** The approval page shows the app's name and what it is asking for, and states that usage is billed under the organization's existing billing terms. Priya holds the Billing role, so she can approve, as could an Admin. A colleague with any other role would be sent back to the app with an access denied error. Her approval covers the entire organization, and the link survives if she leaves the company. The organization's Admin and Billing members usually receive a confirmation email.

**Managing the link.** Later, the company opens the Linked platforms page in the Claude Console, where it can set the monthly spend limit for the platform or unlink at any time.

**Unlinking.** When the company unlinks, its Admin and Billing members usually get another email. New calls usually stop within about 10 seconds, while calls in progress finish and are charged to the company. The app should then show a clear message and a way to link again.